**Clear these roles before confirming unified Claude**

Custom roles built to keep members on Cowork (local mode) in Claude Desktop can pick up the unified capability by accident. The risk comes at one moment: a role list appears with the eligible custom roles already selected, and an Owner confirms it unchanged. To avoid that, the Owner clears the selection for the roles held by members who should remain local, and only then confirms. That list opens when the Owner switches on the **Chat and Cowork unified** toggle.